**Comparison: where each part of a Claude Managed Agents run takes place**

Claude Managed Agents gained self-hosted sandboxes as a public beta feature. A self-hosted sandbox is an environment for running an agent's tools that the customer controls and configures, used in place of Anthropic's infrastructure. It can be hosted in two ways, which makes three arrangements to compare.

| Arrangement | Where tools execute | Where the agent loop runs |
|---|---|---|
| No self-hosted sandbox | Anthropic's infrastructure | Anthropic's infrastructure |
| Self-hosted sandbox on the customer's own infrastructure | A customer-configured sandbox on infrastructure the customer runs | Anthropic's infrastructure |
| Self-hosted sandbox with a managed provider | A customer-configured sandbox whose compute and isolation the provider handles | Anthropic's infrastructure |

The right-hand column is the same in every row. Choosing a self-hosted sandbox relocates tool execution, along with the files that tool execution uses, but it leaves the agent loop with Anthropic.

The second and third rows differ in who operates the underlying resources. A customer can run the sandbox on its own infrastructure, or it can let a managed provider take care of compute and isolation. Anthropic names Cloudflare, Daytona, Modal and Vercel as examples of such providers. In both cases the sandbox is one that the customer controls, so using one of these providers still counts as the self-hosted option.